**Looking up the limit row behind a Claude Enterprise member's effective limit**

A SpendSummary, the computed per-member report row in the Claude Enterprise Admin API, includes a `spend_limit_id` that identifies which configured limit applies to that member. To see the full record behind that `spl_` ID, or behind an ID returned by a POST call, request `GET /v1/organizations/spend_limits/{spend_limit_id}`. The reply is a single SpendLimit object. Expect a 404 when the organization has no limit with that ID. The call works with a key holding `read:spend_limits`, and the public beta API serves Enterprise plans that have usage credits turned on.